Two projects pioneered interactive interfaces on top of the Model Context Protocol before a formal standard existed: OpenAI's Apps SDK and MCP-UI. Their architectures heavily shaped a later effort to merge both approaches into one open standard. That effort was SEP-1865, created on 2025-11-21, and the extension it proposed is named MCP Apps.